The streaming pause of the Claude API's beta advisor tool is the interval in which the executor model's output stops and the advisor model works. It happens because the advisor sub-inference does not stream. A `server_tool_use` block with `name: "advisor"` signals the call, and the pause begins at that block's `content_block_stop` event. Until the advisor finishes, the client gets nothing but standard SSE `ping` keepalives, roughly every 30 seconds. A short advisor call might end before any ping is sent.